A game studio's internal tools team has a collector that wakes up periodically and must fetch every Claude organization event recorded since its last poll. The team also plans to replace its API key and wonders whether the saved position will still work.

A catch-up loop on the Compliance API Activity Feed covers the first need. It begins at the stored cursor (an opaque position marker) and lets `has_more` and `first_id` drive the iteration:

```text
cursor = stored_cursor
loop:
  page = GET /v1/compliance/activities?before_id={cursor}&limit=5000
  store(page.data)
  if page.first_id is not null:
    cursor = page.first_id
  if not page.has_more: break
persist(cursor)
```

The null check keeps the existing cursor when a page has no `first_id`. Persistence happens once, after the loop ends. As for the key change, Activity Feed cursors survive key rotation, so the collector continues from the same stored value with the new key.